Credential matching in Claude Managed Agents (beta) pairs each Model Context Protocol (MCP) server with a credential by URL. The vault, a registered collection of credentials attached to the session, must hold a credential whose `mcp_server_url` refers to the same server as the `url` in the agent's `mcp_servers` array. Without such a credential, the platform still attempts the connection, but unauthenticated. On Amazon Bedrock, AgentCore Gateways replace server URLs.